Who decides what the assistant can do when Claude is connected to a tool that identifies companies visiting a website? For one connector in the Claude marketplace, the listing says the user does, staying in control of the assistant's actions. Access comes through the user's own account with the vendor, which they use to sign in. That vendor, and the name of the connector, is Leadfeeder.